# Case study: a Linux startup script copied to a MacBook

A developer wanted to test a `self_hosted` environment for Claude Managed Agents (beta on the Claude API and Claude Platform on AWS) on a laptop. She copied the team's Linux script for the `ant` CLI worker:

```bash
mkdir -p /workspace
ant beta:worker poll \
  --environment-id "$ENV_ID" \
  --environment-key "$ENV_KEY" \
  --workdir /workspace
```

**What went wrong.** The first line failed. The macOS root volume is read-only, so `mkdir` cannot create `/workspace` there. That also left `--workdir` pointing at a missing directory, and the directory must already exist when the worker starts. The worker downloads skills into it, and tools read and write their files there.

**The repair.** She moved the working directory to a writable place under her home directory. Dropping the flag would have made the worker use its default, the current directory (`.`), but she preferred a dedicated folder.

```bash
export ANTHROPIC_ENVIRONMENT_ID="$ENV_ID"
export ANTHROPIC_ENVIRONMENT_KEY="$ENV_KEY"
mkdir -p "$HOME/workspace"
ant beta:worker poll --workdir "$HOME/workspace"
```

The shorter command works because `--environment-id` (the environment to poll) and `--environment-key` (the credential that authenticates the worker with it) also read from those two variables on the worker host.

**A second difference from Linux.** She had a newer Bash early in her `PATH` and assumed the worker would pick it up. The worker's `bash` tool ignores `PATH` and runs `/bin/bash` directly, which every Linux or macOS worker host must have at that exact location. On macOS, that binary is the system Bash 3.2.

**Left for later.** Her test agent had no memory stores. Using them on macOS requires preparing the macOS host first.